**The speedometer example in the Claude Cookbook vision notebook**

The speedometer example in the Claude Cookbook's vision best-practices notebook (published May 8, 2024, with its Python code set to `claude-opus-5-5`) demonstrates few-shot prompting, which is adding solved examples ahead of the real question. Asked "What speed am I going?" with only the target image, Claude answered 140 kilometers/hour, the wrong unit. Two example exchanges were then placed first: a 70 image answered "You are going 70 miles per hour." and a 100 image answered "You are going 100 miles per hour." Claude's next reply was correct at 140 miles per hour. Few-shot prompting with images does not succeed every time.